**Studying unfamiliar code with Claude Code**

Facing a codebase or protocol that is new to you, ask Claude Code to draw it as an ASCII diagram. For code you don't yet understand, have Claude generate a visual presentation in HTML that explains it. To find holes in what you think you know, set up a routine where you give your own explanation and Claude responds with follow-ups that close the gaps. That last approach is built as a spaced-repetition skill.